The slow-command reminder for Claude Opus 5.6, sent as a system message, opens with "One of your commands was slow. From now on, make slow commands finish sooner." It then tells the model to keep running every test and check just as often. Slow commands such as test suites are to be split into independent parts and run at the same time in one tool call. Scripts written to check or measure something should finish in about a minute, unless a reliable answer needs a longer run.